# One fix from start to review, with the Sentry autofix extensions

Anthropic's Sentry autofix quickstart fixes production errors with one Claude Managed Agents session per Sentry issue. Several optional extensions in its CLAUDE.md attach at different moments of a fix.

**1. Finding the issue.** The base design waits for Sentry's signed `issue` / `created` webhook. The alternative is a scheduled deployment that runs `search_issues` every hour and looks for new unresolved issues.

**2. Kicking off.** The kickoff is normally a `user.message`. The Outcomes extension sends `user.define_outcome` with a rubric instead.

**3. Following the session.** The host's hand-written loop lives in `drive()`. `SessionToolRunner` can replace it and reconnects dropped streams:

```ts
client.beta.sessions.events.toolRunner(sessionId, {tools})
```

The runner reports neither `budget_reached` nor `retries_exhausted` stops, and it omits the agent's final message. That gap is the reason the quickstart reads the stream on its own.

**4. Judging the fix.** Under Outcomes, a grader sends weak fixes back for another iteration. The suggested rubric asks for a new test that fails before the fix, a whole suite that passes afterwards, and a diff limited to what the root cause needs.

**5. Waiting for review.** While the pull request is open, a second custom tool can ask to turn off a LaunchDarkly flag for the broken code path. Like `open_pull_request`, it is handled on the host. The flag key is fixed in config, and the host makes no call to LaunchDarkly until a person approves through something like a Slack button or a CLI prompt.